**Q: What does `/kb-article` do in Anthropic's customer support plugin?**

It drafts a knowledge base (KB) article that is meant to be ready to publish. The skill belongs to the customer-support plugin in Anthropic's GitHub repository anthropics/knowledge-work-plugins, a plugin designed primarily for Cowork, Anthropic's agentic desktop application, which also works in Claude Code. The starting material can be a support issue that has already been resolved, a question customers commonly ask, or a workaround someone has documented. From that input, `/kb-article` produces an article structured for two goals: searchability, so customers can find it, and self-service, so they can solve the problem on their own.